**Does a memory's history vanish with the memory?**

No. After a memory is removed from a Claude Managed Agents memory store (beta), the record of its earlier changes remains, so an audit can include entries that no longer exist. Past records might still be deleted once 30 days have passed since they were written. The history survives the deletion because of where it lives: memory versions, the immutable `memver_...` snapshots created by every mutation, belong to the store rather than to any one memory.